To change how far Claude Tag's workspace search reaches in Slack, sign in as an Owner of your Claude organization, since the change requires that role. Go to **Claude's access > Channels** and pick the scope: the **Slack** page, one workspace's page, or one channel's page. Open its **Advanced** tab and look in the **Channels** group. The control there is **Channels Claude can search**.